Plugin-dev's skill-development skill uses a hooks example to show a weak description for a Claude Code plugin skill. It calls this one bad because it is vague, has no specific trigger phrases and is not third person:

```yaml
description: Provides guidance for working with hooks.
```

Its good version uses third person, specific phrases and concrete scenarios:

```yaml
description: This skill should be used when the user asks to "create a hook", "add a PreToolUse hook", "validate tool use", or mentions hook events. Provides comprehensive hooks API guidance.
```